**Allowing `www.googleapis.com` as a shortcut**

*One host that covers lots of Google APIs seems tidier than a long list. Can I put `www.googleapis.com` in my self-hosted Agent Proxy identity entry and be done?*

Don't. `www.googleapis.com` is a shared host: it serves several Google APIs. Shared hosts are one of the kinds of host that must stay out of `allowed_hosts` for a `gcp_access_token` or `aws_credentials` entry in the self-hosted Agent Proxy's secrets file. Calls through those entries run as the proxy's own cloud identity, so sessions could end up reading its cloud secrets or getting credentials that work outside the proxy.

Turning on `SELF_HOSTED_AGENT_PROXY_BLOCK_DANGEROUS_CLOUD_CALLS` doesn't make the shared host acceptable. That variable's blocks are best effort, and the exclusion applies with or without it.